The head of developer tooling at a midsize company spends hours editing a list of commands that the coding assistant may run without asking, and each team keeps requesting additions. He wants to know whether another company has dropped such lists. According to Anthropic's August 7, 2026 article, Garner Health did. It pushed Claude Code auto mode as the default to all 550 employees via managed settings, where admins set Claude Code configuration for an organization. The move standardized a company-wide software development lifecycle (SDLC) that no longer depends on hand-curated command allowlists. In auto mode, each tool call goes through a classifier targeted at blocking actions that are irreversible, destructive, or aimed outside the user's environment. Admins pin an organization-wide default permission mode with `defaultMode` in managed settings.